**Why Claude's managed review left no approval and no commit**

After Claude comments on a GitHub pull request through Anthropic's managed service, the PR carries neither an approval nor a block from Claude, and no fix has been committed to the branch. That is expected behavior. Deciding what to do is left to a person, who edits the code and pushes the change. Posting findings only is a defined boundary of Code Review, which is available on Team and Enterprise plans.